Kenji teaches a university course on software design, and his students are writing error handlers for a Claude API app that retrieves web pages by address. One student has handled three failure codes and asks whether the job is finished.

It is not. In the Claude API beta Messages reference, the web fetch tool's result error code type, `BetaWebFetchToolResultErrorCode`, has ten values. The student's three, `invalid_tool_input`, `url_too_long` and `url_not_allowed`, are among them, which leaves seven more that the handler does not yet cover.

Kenji also warns the class against reusing the web search list. That tool has its own type, `BetaWebSearchToolResultErrorCode`, with six values. The two types share `invalid_tool_input`, but they are defined separately and have different counts.